`references/search-strategies.md` and `references/source-ranking.md` are the two reference files of the `discover-brand` skill in Tribe AI's Brand Voice plugin, to be consulted for detailed discovery patterns and algorithms. The first contains platform-specific search queries, query patterns by platform, and tips for maximizing discovery coverage. The second contains source category definitions, ranking algorithm weights, and triage decision criteria.